The initiating-coverage report template in Anthropic's anthropics/financial-services repository calls pages 8-19 "Company 101". They begin with a Company Description one page long. Its overview runs 3-4 paragraphs covering what the company does in plain English, how it makes money, who its customers are, its geographic presence and its scale or size metrics. A business model diagram or visual accompanies the text to show how the company creates value.